Say a Python service wants a single Claude request attributed to the person it serves, user `4f2a`. It wraps the Anthropic SDK call so that OpenTelemetry baggage, meaning key-value pairs carried in a request header, is attached before the call and detached afterward:

```python
from anthropic import Anthropic
from opentelemetry import baggage, context

client = Anthropic()

token = context.attach(baggage.set_baggage("user.id", "4f2a"))
try:
    reply = client.messages.create(
        model="claude-opus-5-6",
        max_tokens=1024,
        messages=[{"role": "user", "content": "Suggest a title for my trip notes."}],
    )
finally:
    context.detach(token)
```

Two cases yield no attribute on the API spans: an ID with an email address in it, and an organization under a HIPAA or FERPA data-handling restriction with Anthropic. The call that creates the entry is `baggage.set_baggage("user.id", ...)`.